Lucía, an engineering manager, watches her plugin edits appear on her own laptop almost immediately. She has just published the catalog to the company's git host and assumes her teammates' installs point at the same live files.

They don't, and the difference comes from how each person added the Claude Code plugin marketplace. Lucía added it from a local directory, and the plugin has a relative-path `source` in `marketplace.json`. In that arrangement Claude Code reads the plugin files in place, so her edits apply at the next session start or after `/reload-plugins`.

Teammates who install from a marketplace hosted in a git repository or at a URL get a copy of the plugin in the plugin cache instead. What runs on their machines is that cached copy, so how they receive a new version is a separate matter from her local reload.